**Why does investigating a vulnerability take an AI agent so many steps? Isn't it one lookup?**

No, a single lookup doesn't settle it. As the Cogent case study on claude.com explains, an investigating agent has to follow a chain of evidence across disparate systems without losing the thread. The chain begins when a vulnerability surfaces in a scanner. That finding points to a specific software version, and the version maps to a set of assets. Those assets then have varying levels of exposure, depending on the compensating controls around them. This chained structure is why Cogent, which builds security agents, cared most about performance on multi-step agentic workflows when it selected Claude Opus and Haiku models.